**Stopping repeated link confirmations in Claude**

Users of a connector see the **Open external link** prompt on every web link it opens through `ui/open-link`, the capability for opening URLs in a browser or native app, unless its author has declared the destination. Declared targets skip the prompt, while other web destinations continue to open after the user confirms. Declaring targets is optional and happens during submission to the Claude Connectors Directory, where the declaration is called the allowed link URIs list.